`built_in_browser_data_import_enabled` is the type of an entry in the `updates` array of a `ClaudeOrganizationSettingsUpdated` activity, returned by the Claude Compliance API's `GET /v1/compliance/activities`. It records that an organization changed the setting that lets members import cookies and site data from other browsers into the Claude desktop app's built-in browser.

```json
{
  "type": "built_in_browser_data_import_enabled",
  "current_value": false,
  "previous_value": true
}
```